Three dates in 2026 each correspond to a pair of Claude models designated by Anthropic for extra safeguards. June 9, 2026 belongs to Claude Fable 5 and Claude Mythos 5. August 31, 2026 belongs to Claude Fable 5.1 and Claude Mythos 5.1, and November 9, 2026 to Claude Fable 5.2 and Claude Mythos 5.2. In every pair the Fable and Mythos models of the same version number share the date. These are the Covered Model designation dates.